**What does `response_inclusion` do on web fetch?**

It decides how fetch result blocks show up in the Claude API response in one specific case: a code execution call in the same response consumed the fetched result and ran to completion. That is how dynamic filtering works, where Claude writes and runs code to filter a page before it reaches the context.

The default value is `"full"`, which keeps those blocks in the response, while `"excluded"` leaves them out. You need `web_fetch_20260318` or later to use the parameter. On Microsoft Foundry, deployments hosted on Azure support only `web_fetch_20250910`, so they don't offer it.

```json
{"type": "web_fetch_20260318", "name": "web_fetch", "response_inclusion": "excluded"}
```